**Taking tools away for a while, then giving them back**

A user asks the agent to plan before acting, so some tools should be unavailable until planning ends and new instructions should apply. Rebuilding `tools` or rewriting `system` at that moment edits content already sent to the Claude API, and on models with preserved thinking, such as Claude Fable 5.2, the conversation's earlier reasoning stops matching. The change has to be added to the conversation instead. The planning instructions go in an appended message, the withdrawal is expressed with `tool_removal`, and the later re-offer uses `tool_addition`.